**What the data-generation templates share**

The two data-generation prompt templates in the Claude Cookbook notebook "Generate synthetic test data for your prompt template" (August 16, 2024), one for users with example values and one for users without, follow a common structure. Each opens by giving Claude context about the situation. Each then directs Claude to think carefully through the specs of every variable (placeholder) individually, and through the user's prompt template as a whole, before it outputs test cases.